The Get Service Account Workspace Member endpoint of the Claude API can be called with curl as follows:

```bash
curl https://api.anthropic.com/v1/organizations/workspaces/$WORKSPACE_ID/service_accounts/$SERVICE_ACCOUNT_ID \
    -H 'anthropic-version: 2026-10-21' \
    -H "Authorization: Bearer $ANTHROPIC_API_KEY"
```

`$WORKSPACE_ID` and `$SERVICE_ACCOUNT_ID` supply the two path values. Despite its name, the `$ANTHROPIC_API_KEY` variable must hold an OAuth access token with the `org:admin` scope, since the endpoint does not accept Admin API keys.